Safe variables are a class of `env` entries in Claude Code settings that includes model selection, timeouts and limits, and feature toggles. Claude Code applies them at startup from every settings file: user, project, local, and managed. One exception limits this rule. A variable that project settings (`.claude/settings.json`) and local settings (`.claude/settings.local.json`) aren't allowed to set stays off limits in those two files, so the startup rule doesn't apply it from there.